Fast mode prices can apply to Claude Fable 5.2 Messages API requests that contain this field:

```json
"speed": "fast"
```

Claude Opus 4.8 has no fast mode and returns an error for such requests. When migrating from Claude Opus 4.8, remove `speed` unless you want fast mode on Claude Fable 5.2. Keep it out of anything still sent to Claude Opus 4.8, retries included. Fast mode is opt-in, so requests that never set the field need no change.